**`check` must not contain the answer**

The clinical-note-extract skill, in Anthropic's anthropics/healthcare repository, gives schema authors a direct warning: "Don't put the answer in `check`." `check` is the schema key describing how an extracted value is validated afterward. The worker, the subagent that extracts values from a clinical note, reads the whole schema, including that key. For this reason the skill calls an enum of candidate codes placed in `check.values` a leak.